A sales rep at a logistics firm has a long written proposal and a prospect who is unlikely to read it. She wants a single page in the company's look, and the design team's queue is full. Claude Design, Anthropic's product for turning an idea into a visual, is meant for this job. She describes what she needs, Claude builds an on-brand first version, and she refines it until it is hers. From there she can share it or hand it off to the tools she already uses.

Turning a proposal into a one-pager is one of the uses Anthropic lists on the Claude Design product page. Another suits product teams: turning a rough idea into a clickable flow that colleagues can react to before anyone writes a spec.